**We're moving from the direct Claude API to Google Cloud, and maybe Foundry later. Do we lose tool search, or drop back to a preview version?**

Neither happens. The tool search tool, which lets Claude discover and load tool definitions on demand, is a stable feature on all of these:

- Claude API
- Amazon Bedrock
- Claude Platform on AWS
- Claude Models on Google Cloud (Anthropic managed)
- Claude Models on Google Cloud (Google managed)
- Microsoft Foundry

Both Google Cloud offerings are covered, whichever you choose. One platform caveat concerns Amazon Bedrock's bedrock-runtime, where tool search is also stable but works through the InvokeModel API and not the Converse API.